Ten minutes is how long the short code stays valid once a user selects **Log in** in the pane of Claude for Microsoft 365, an early access Office add-in in Claude for Government. Someone who gets called away mid-sign-in and comes back to Word later than that finds the code past its limit. The option that the pane presents at that point is **Start over**.